Before linking his accounting software to an AI assistant, the owner of an auto repair shop has two plain questions: what will his staff be able to see through it, and will his conversations be used for training?

Lina Ochman, Anthropic's Head of U.S. SMB, answered both in her September 10, 2026 article about the Claude SMB Tour, where owners raised such questions at every stop. She told small business owners that they control whether their conversations are used to improve Claude, and that on Team and Enterprise plans Anthropic does not train on them by default. She also wrote that existing permissions carry over: if an employee can't see something in QuickBooks today, they can't see it through Claude. Ochman added that Anthropic builds strong security and safeguards into its product and models.